While building a small HTTP wrapper for a game studio's tooling, Kenji needs to decide which header arguments his upload function should require. The function sends revised skill files to the Claude API, and he wonders whether callers must always supply a version string and a workspace.

On the Create Skill Version endpoint, `POST /v1/skills/{skill_id}/versions`, the headers `anthropic-version` and `anthropic-workspace-id` are both optional, and both take strings. Kenji therefore makes them optional arguments and attaches each one only when a caller provides a value. A request to `api.anthropic.com` might carry just the first of them:

```bash
-H 'anthropic-version: 2026-10-21'
```

The example request for Claude Platform on AWS sends the second header as well, in the form `anthropic-workspace-id: $ANTHROPIC_AWS_WORKSPACE_ID`.